Programmatic access for MCP tunnels on Claude Platform (research preview) lets the tunnel stack in your network authenticate to the Tunnels API through Workload Identity Federation. It has three requirements: permission to manage federation rules, a registered OIDC issuer, and a federation rule with the `workspace:manage_tunnels` scope.